**Q: I keep seeing "adaptive" and "extended" thinking in Claude model comparisons. Are those two names for one feature?**

They are two different modes. With adaptive thinking, the Claude model decides how much to think, and you steer that decision through the effort parameter. With extended thinking, you set things manually through `budget_tokens`; this is the mode found on earlier models. Claude Haiku 4.5 is an example of the extended kind, enabled with `thinking.type: "enabled"`, and it has no effort support. Claude Haiku 5.5 uses adaptive thinking, and on Claude Fable 5.2, Claude Opus 5.6 and Claude Sonnet 5.6 adaptive thinking is always on.